With a free hour before a meeting, a freelance developer wants the sample document-wiki project running with as little setup reading as possible.

The fastest path for the knowledge-wiki quickstart in anthropics/claude-quickstarts is to let Claude drive the setup:

```bash
cd managed-agents/knowledge-wiki
claude "walk me through setting up the knowledge-wiki quickstart"
```

The manual route has four main steps:

```bash
pip install -r requirements.txt
export EDGAR_USER_AGENT="your-name your-email"
python3 fetch_data_room.py --tier=core
jupyter lab distill_documents_into_knowledge_wiki.ipynb
```

He sets `EDGAR_USER_AGENT` to his name and email because the SEC asks for a contact. The `core` tier is 8 filings and 2.8 MB of text, the same set used in the notebook's recorded run. The last command opens the notebook, which he runs top to bottom.